**Finding the Claude Code session behind a pull request**

Given the URL of a pull or merge request on Bitbucket, GitLab, GitHub, or GitHub Enterprise, Claude Code can locate the session that created it. Open the session picker with `claude --resume` or `/resume` and paste the URL. Narrowing the list by ordinary text is just as direct, since most printable characters start filtering, and so does `/`. The exceptions are `j` and `k`, which navigate, and `Space`, which previews. This filtering state is the picker's search mode.